**Q: Our automation sends Claude Code prompts that `@`-mention well over a hundred MCP resources. The telemetry stops at exactly 100. Did the rest fail to load?**

No, the extra mentions still resolve. What you hit is a logging cap on the `claude_code.at_mention` OpenTelemetry event. Every time Claude Code reads a prompt, it emits no more than 100 of these events with `mention_type` set to `"mcp_resource"`. A separate cap of 100 applies to events whose `mention_type` is `"agent"`. Any mention beyond either limit works as usual but leaves no event behind.

For example, a prompt with 130 MCP resource mentions and 20 agent mentions yields at most 100 `"mcp_resource"` events and at most 20 `"agent"` events. If your dashboard shows a flat 100, read it as "100 or more".